`nav-tieout` is a skill in the statement-auditor plugin of Anthropic's anthropics/financial-services repository that recomputes a limited partner (LP) capital account, and it specifies where the numbers come from. Claude is told to pull each input from the fund's net asset value (NAV) pack. The skill lists those inputs as the LP commitment percentage, the fund-level profit and loss (P&L) components, the fee and expense totals, and the waterfall outputs.